People who take part in Prosper Global's programs, and those who live near them, need a way to tell the organization what works, what does not, and when something has gone wrong. Their messages range from questions and suggestions to safeguarding concerns and complaints about how staff behave. They arrive in person, at help desks, on forms, and over hotlines, often in a local language such as Burmese, Ukrainian, Spanish, or French, out of dozens. Prosper Global's channel for all of this is CARM, the Community Accountability Reporting Mechanism.